A separate prompt, a separate owner and a separate set of evals all survive when a subagent is wrapped as a tool for the main agent. The conversion alters the route by which the subagent is called, not the fact that it is maintained as a distinct component. Anthropic's single-agent-loop-kit lists this first among the things that step 4 of its skill, "Keep a subagent, called as a tool", does not fix.